**When did Enterprise access to the Claude Science desktop app end?**

*I manage software for an Enterprise plan organization and I'm updating our internal list of retired tools. A friend on Pro says the app stopped for her on December 16, 2026. Should I record that date for us?*

Record January 8, 2027. That is the day access to the Claude Science desktop app ended for Enterprise plans. Your friend's date is right for her account: Pro, Max, Ultra and Team plans lost access earlier, on December 16, 2026.

For the replacement column in your list, Claude Science is now in Claude. It is worth noting there too that saved work won't be deleted but won't move automatically, and is added to Claude at claude.ai/move-claude-science.